**Briefing: Cursor's cloud agents session at Code with Claude San Francisco**

**Speaker.** Alexi Robbins, Head of Engineering for Cursor's async agents, gave the Code with Claude San Francisco session titled "Giving coding agents their own computers: how Cursor built cloud agents." The session page on claude.com offers a recording.

**Topic.** Robbins's subject was how Cursor gave each of its agents an isolated virtual machine (VM). In the terms of the title, the VM is the agent's own computer, separate from the machine that the developer works on.

**The problem as framed.** The session description opens with the claim that "local agents hit a ceiling." A local agent is a coding agent that runs on the developer's own machine, and the description names three limits for such agents:

1. They compete for the resources of that machine.
2. They can't verify their own work.
3. They bottleneck at one or two tasks at a time.

**What Cursor built.** With a dedicated, isolated VM for every agent, Cursor's cloud agents can do four things, according to the same description. They write code. They spin up browsers. They test the changes that they themselves made. They deliver merge-ready PRs, meaning pull requests, or proposed code changes, that are in a state to be merged. The agents do this work in parallel, where a local setup was described as stalling at one or two tasks.